`client.beta.sessions.events.send`, called with a `session_id` and an `events` list, is how Python code gives an instruction to a Claude Managed Agents session. The instruction is a `user.message` event, and its `content` is itself a list of blocks; here it holds one `text` block.

```python
client.beta.sessions.events.send(
    session_id=session.id,
    events=[{"type": "user.message", "content": [{"type": "text", "text": "Review the auth module"}]}],
)
```

Open the session's event stream before making this call, since the stream carries only events that happen after it opens.